Edits to a Claude Design project's metadata, such as a new name or description, show up in the Compliance API feed (`GET /v1/compliance/activities`) along with the names of the changed fields. Entries like "name", "description", "project_type" and "design_systems" are collected in `updated_fields`. If the edit altered the project's type, the resulting type ("project", "template" or "design_system") is reported in `project_type`; an edit that left the type alone carries no such value. These events use the activity type `design_project_updated`.